**Our tools are served by `EnvironmentWorker`. Anything to do before enabling async tools in Claude Managed Agents, and how do I control parallelism?**

Update first. A client that serves calls with `EnvironmentWorker` or with the session tool runner has to be on the latest version before it handles sessions with async tools, the Managed Agents beta setting under which the agent keeps working while its tool calls run.

How many calls run at the same time is governed by an option that both of them have, `max_concurrent_calls`. The TypeScript SDK spells it `maxConcurrentCalls`, and the Go SDK spells it `MaxConcurrentCalls`.